Forwarding a domain to any link is free under WeInc's terms, but placing a WeInc website on one's own domain belongs to Starter, a WeInc offering. In either case the user needs a WeInc account, and they can create one for free at the point where Claude asks them to sign in. These conditions apply to the Claude plugin Domain for Anything by WeInc.